A woman who runs marketing for a regional chain of bike shops has noticed that customers increasingly ask AI assistants where to buy, and she wonders whether any tool she can use from within Claude would show her how her shops fare in those answers. Browsing the Claude Marketplace on claude.com, she finds a plugin called Notra, whose tagline reads "Track AI search visibility". The phrase refers to how a brand shows up when people search through AI assistants. The listing sits at claude.com/marketplace/plugins/notra and carries an "Add to Claude" link, which opens in a new tab. Following that link is how she brings the Notra plugin into Claude.